The SAP-like score in the developability reference of Binder Gauntlet, Anthropic's binder design skill in anthropics/life-sciences, is a per-residue value after Chennamsetty et al. 2009. It sums, over atoms within a 5 Å (or 10 Å) sphere, the ratio of atom SASA (solvent-accessible surface area) to the maximum side-chain SASA of that residue type, multiplied by residue hydrophobicity on the Black & Mould scale with Gly = 0. The maximum per-residue SAP and the free-surface residues with SAP > 0 are reported, and their count is compared with the positive control or reference proteins rather than a fixed cut-off.